Facing an empty file, a security consultant wonders how to organize her client's rules about which automated findings matter. She has three kinds of notes: things to drop outright, questions for judging unclear cases, and guidance on patterns that recur in the client's systems.

Those notes match the format that the Claude Code Security Reviewer Action expects. A custom false positive filtering file, which tells the action how to filter out findings that are not real vulnerabilities, should be plain text with three main sections:

1. HARD EXCLUSIONS lists patterns that should be automatically excluded from findings.
2. SIGNAL QUALITY CRITERIA holds questions to assess whether a finding represents a real vulnerability.
3. PRECEDENTS gives specific guidance for common security patterns in the environment.

She sorts her notes under these headings and passes the file's path to the `false-positive-filtering-instructions` input.